**`canUserPurchaseCredits` and `hasChargeableSavedPaymentMethod` (TypeScript Agent SDK)**

These two optional booleans appear in `rate_limit_info` on an `SDKRateLimitEvent` whose `errorCode` is `"credits_required"`, meaning a claude.ai subscription's included usage is exhausted. `canUserPurchaseCredits` indicates whether the authenticated user can buy credits for the account. `hasChargeableSavedPaymentMethod` indicates whether a saved payment method is on file. Both fields, along with `errorCode`, are absent from rate-limit events that are not credits-required rejections, and all three require Claude Code v2.1.181 or later.

```typescript
errorCode?: "credits_required";
canUserPurchaseCredits?: boolean;
hasChargeableSavedPaymentMethod?: boolean;
```